Did a surgical patient develop an infection within 30 days? Were antibiotics given within the correct window before incision? Clinical registries need answers to questions like these, as well as figures such as BMI at admission and door-to-balloon time. The answers sit buried in the records that hospitals generate every day, including surgical reports, medication records, lab results and physician notes. Anthropic's case study on Carta Healthcare gives the name for the job of digging them out: clinical data abstraction.